**Q: We rebuilt the sandbox image, pushed it under the same tag, and nodes still run the old one. We set `image.pullPolicy` a while ago for self-hosted Claude Managed Agents on Kubernetes. Related?**

Very likely, if the value you set in `cma-values.yaml` was `IfNotPresent`. That policy makes sandboxes use images already on the nodes, so a node that holds an image under that tag keeps running it. Under `IfNotPresent`, never reuse a tag.

The policy exists to solve a different problem: by default, sandboxes can't start while your registry is down. With `IfNotPresent`, they can start from images that the nodes already have. You are trading dependence on registry uptime for a rule that each tag is used for one image only.

```yaml
image:
  pullPolicy: IfNotPresent
```